Sergei keeps local copies of several memories in his repository. He needs to know whether a copy is out of date, and he does not want a later update to overwrite a change that someone else made.

Each item returned by the `anthropic_beta_memories` data source in the Anthropic Terraform provider (public beta) has a `content_sha256` attribute. It is the lowercase hex SHA-256 digest, 64 characters long, of the memory's UTF-8 `content` bytes. It is always populated, regardless of the `view` argument, so it is there even when `content` is `null` under the default `basic` view.

The server applies no normalization, which means a client can compute the same hash locally. Sergei hashes the UTF-8 bytes of his copy and compares the result with `content_sha256` as a staleness check. The same hash serves as the value for a `content_sha256` precondition on update.